Analysts using a data notebook assistant on Claude Platform on AWS attach new databases mid-session. The query tool for each database is generated at attach time, so nobody could have listed it when the chat began. The team currently restarts the conversation.

Mid-conversation tool changes (beta) avoid the restart on supported models such as Claude Fable 5.1, though not Claude Sonnet 5. The header `inline-tools-2026-09-15` lets an application add and remove tools on the Claude API, Claude Platform on AWS, Claude Models on Google Cloud (Anthropic managed) and Microsoft Foundry. Under it, a `tool_addition` may carry the full definition instead of a `tool_reference`:

```python
{"role": "system", "content": [
    {"type": "tool_addition", "tool": {"type": "tool_definition", "definition": {
        "name": "query_orders", "description": "Query the orders database",
        "input_schema": {"type": "object", "properties": {"sql": {"type": "string"}}}}}},
]}
```

During the beta, the computer use and browser use tools cannot be defined this way; declare them in `tools` and add them by reference.